**Q: Shift-click or ctrl-click with the Claude Messages API browser toolset. Possible?**

Yes. The inputs for `left_click` and `right_click` include an optional `modifiers` string, a modifier key chord that is held for the duration of the action. Examples are `"shift"`, `"ctrl+shift"` and `"cmd+alt"`.

A shift-click on an element looks like this as a `left_click` input:

```json
{
  "target": {"type": "ref", "ref": "ref_7"},
  "modifiers": "shift"
}
```

`BrowserLeftClickInput` and `BrowserRightClickInput` have the same three fields. The `target` is a `BrowserClickTarget`, which is either a viewport coordinate or an element reference from a prior `read_page` or `find` result. The `modifiers` and `tab_id` fields are both optional and may be a string or null.